**Q: I keep hesitating before I paste lab material into Claude. Is there a quick mental check for whether something is okay to share?**

Claude Academy's beta course AI Fluency for Scientists recommends three questions, to be asked before you share anything with an AI tool:

- Whose data is it?
- Could the data identify a person?
- Does your agreement with this tool cover this data?

Some sharing decisions are easy and many are not, and the questions are meant to help you decide. A collaborator's unpublished results raise the first question, and a screenshot with patient sample IDs in the background raises the second. The answers feed your own judgment, while your institution's policy and your agreements make the final decision.